**Four operations on Linear projects**

Listing, getting, creating and updating are the four operations on Linear projects that have a matching tool in Claude's marketplace plugin for Linear. In that order, the tool names are `list_projects`, `get_project`, `create_project` and `update_project`. These project tools make up four of the 22 tools published for the Linear connector for Claude on claude.com.